Joint client engagements in multiple industries were under way by August 25, 2026, the day a global partnership between two firms was made public. Further collaboration was expected to follow wherever the highest-value opportunities exist. The firms were Anthropic, maker of Claude, and Bain & Company, which the same announcement named a Global Premier partner in the Claude Partner Network.